How AI tools are changing investment research and financial modeling is the question behind a session that Anthropic held together with British Columbia Investment Management Corporation, known as BCI. Claude's Financial Analysis Solution is the tool that the session names as its example. Anthropic describes the session as combining product innovation with proven implementation strategies from the field. It is offered on demand under the title "Transforming Financial Analysis at scale: How BCI leverages Claude's Financial Analysis solution."